Tom teaches an evening class for new craft sellers, and a student has asked what jobs one Claude add-on for Etsy search can actually handle. He wants an accurate list for his handout.

The add-on, SEO Optimize Listing for Etsy, is a plugin in the Claude marketplace, and it includes five skills, each covering one task:

- `category-and-attributes` checks an Etsy listing's category and fills in attributes such as colour, occasion or size.
- `check-listing-seo` reviews one listing's SEO (search engine optimization) and says what to fix first, without rewriting it.
- `improve-description` rewrites a description while keeping its practical details.
- `optimize-many-listings` improves titles, tags and descriptions across many listings, with preview and approval.
- `write-title-and-tags` writes or improves a title and its 13 tags.

Tom can add that the plugin also includes the Makebox connector, which connects to `mcp.makebox.ai`.